**Where would Claude look for webhooks?**

A heading such as "Advanced features" does not say whether webhooks are covered. Anthropic's sample API reference file for an Agent Skill settles the question in its opening lines by writing the entry as "Advanced features (batch operations, webhooks)". Create, read, update and delete operations are flagged the same way, under "Core methods (create, read, update, delete)". Authentication and setup, error handling patterns and code examples each get an entry as well. These lines make up the file's table of contents, placed under `## Contents`, which lets Claude jump to the right section.